**How a local file change reaches a memory store**

Memory stores in Claude Managed Agents (beta) live on Anthropic's side. When a session runs in a self-hosted sandbox, the SDK's `EnvironmentWorker` keeps a local copy under `/mnt/memory/` and periodically reconciles it with the store. Two options govern this process: the sync interval and delete propagation. Python accepts them in the `EnvironmentWorker` constructor or in the `client.beta.environments.work.worker()` factory, TypeScript in the options object, and Go in `environments.EnvironmentWorkerOptions`.

The interval answers the question of *when*. It is 15 s unless changed and cannot be set below 5 s. Each SDK uses its own unit: `memory_sync_interval` counts seconds, `memorySyncIntervalMs` counts milliseconds, and `MemorySyncInterval` is a duration. Lowering it shrinks the period during which a copy can be stale, and raises the number of memory-store requests.

Delete propagation answers *whether a local removal becomes a remote one*. Under `"enabled"`, the default for `memory_sync_deletions` (`memorySyncDeletions`, `MemorySyncDeletions`), the worker deletes from the store only after a later sync confirms that the file is still gone. Under `"log_only"` it performs the same checks and merely logs the deletions it would have made, which serves as an audit before trusting `"enabled"`. Under `"disabled"` it never deletes from the store. Uploads and downloads proceed identically in all three modes.

One case remains: both sides changed. If the agent modifies a file that was also modified remotely since the previous sync, the store wins. At the next sync the worker overwrites the local file with the store's version and logs a warning. The agent's earlier `write` or `edit` call has already succeeded and no error is delivered to it, though it can read the file again and redo its change.